Step one of the eval-audit-and-sweep skill, from Anthropic's "Picking the Right Model" workshop, is titled "Locate the eval." It tells Claude to find three things in the user's evaluation: the golden set, the judge/scoring function, and the entrypoint that runs one full pass. If the user has not pointed at a specific directory, the skill instructs Claude to ask.